Push-notification registrations are what Claude holds in order to send notifications to a person's phones, desktop apps, and browsers. They belong to the person's account, not to an organization. The beta Admin API member sign-out for Claude Enterprise, `POST /v1/organizations/users/{user_id}/sign_out`, removes them, and Claude stops sending notifications to those devices. The removal runs asynchronously. It usually completes within a minute, can take longer in rare cases, and isn't confirmed by a 200 response.